To make a candidate stop scrolling, Anthropic's Small Business plugin has Claude start a job post with 2–3 sentences on the reason for the role, the problem it addresses, or the company's current moment. The good example given is: "We're doubling our go-to-market team this year and need someone to own how we show up in enterprise accounts — from first touch through renewal." A generic line like "We are looking for an experienced marketing manager." is marked bad. The job-post-builder skill's Job Post Structure Guide calls this part the Opening Hook.